PlaceCall, a plugin in the Claude marketplace that phones US businesses with an AI caller, has several uses named in its listing. According to that listing, a user can have it check whether a place is open, confirm hours or availability, ask a specific question, or book a table.